**Q: My images are loaded in LlamaIndex. Which call actually sends them to Claude together with my question?**

Use the `complete` method of `AnthropicMultiModal`, LlamaIndex's multi-modal class for Claude. It takes the text in `prompt` and the loaded images in `image_documents`, so both travel in a single call. Here is the Python from the Claude Cookbook's "Multi-modal" notebook of March 8, 2024:

```python
from llama_index.core import SimpleDirectoryReader
from llama_index.multi_modal_llms.anthropic import AnthropicMultiModal

image_documents = SimpleDirectoryReader(input_files=["prometheus_paper_card.png"]).load_data()
anthropic_mm_llm = AnthropicMultiModal(max_tokens=300)

response = anthropic_mm_llm.complete(
    prompt="Describe the images as an alternative text",
    image_documents=image_documents,
)
print(response)
```

That prompt asks for an alt-text style description. Printing `response` shows the generated text, which in the notebook's run described the Prometheus diagram's title and main parts. Set `ANTHROPIC_API_KEY` before running it.